**Export size limits in Claude Desktop on 3P**

An export in Claude Desktop on third-party (3P) saves a user's data to a zip file for import on a new device. It holds up to 20 GB of data and 5,000,000 files. Past either limit, it leaves out all of a project's files, all of a session's attached files, or all of a session's output files, beginning with whichever is largest in total. A whole design or slide deck can also be left out, and the export's last screen lists it.